**Saving a shared environment with the unified HIPAA configuration**

Saving is a required step for a shared Claude Code cloud environment once the unified HIPAA configuration is applied to the organization. Until an Owner saves the environment with that configuration in place, sessions get none of its domains. The Owner therefore saves even when every field already holds the right value, and accepts the notice if one appears. The developer then starts a new session in the shared environment.